The singleton hierarchy of the Zoom Windows Meeting SDK, a tree navigated from root services down to features, has a maximum depth of 4. The Zoom plugin's guide in Anthropic's knowledge-work-plugins repository lists two paths that reach it. One runs `IMeetingService` → `IMeetingBOController` → `IBOCreator` → `IBatchCreateBOHelper` and serves bulk breakout room creation. The other runs `IAuthService` → `INotificationServiceHelper` → `IPresenceHelper` → `IBatchRequestContactHelper` and serves bulk contact operations.